On the day Anthropic retired the Claude Sonnet 3.5 models, October 28, 2025, it also deprecated another Sonnet model. That model remained functional on the Claude API until February 19, 2026, when it was retired and became unavailable. A developer who finds its ID, `claude-3-7-sonnet-20250219`, in an old configuration file is looking at Claude Sonnet 3.7. Anthropic recommends `claude-sonnet-5-5` in its place and advises testing an application thoroughly with a replacement model.